CrowdStrike's Frontier AI Readiness and Resilience Service pairs Claude Opus with CrowdStrike's AI Red Team Services and proprietary agent frameworks. It continuously hunts for latent zero-days in customer applications, validates findings, and accelerates remediation before new code reaches production. Anthropic's May 21, 2026 article on its cybersecurity partners described CrowdStrike's platform as trusted by more than 60% of the Fortune 500.